**Q: I cloned the Claude Code Migration Kit. Which prompt do I run first, and does it need any setup?**

Start with `prompts/00-feasibility.md`. The Claude Code Migration Kit, in Anthropic's GitHub repository anthropics/code-migration-kit-with-claude-code, is a starter kit for large-scale language migrations, and this prompt is meant to run before anything else. It produces two things: a feasibility report on moving your codebase to another language, and a verdict on the migration.

The prompt lists no prerequisites. It has two placeholders to fill in: `[target language]`, the language you would migrate to, and `[kit path]`, the location of the kit, which the prompt uses to point Claude at the kit's `README.md`.